Finding high-growth companies, completing diligence in seconds and moving on an opportunity ahead of other firms are uses that Crunchbase attributes to its Claude marketplace listing. A further use, in Crunchbase's description, is aimed at product makers: showing their customers where markets may be moving, within the product itself and with no engineering lift. These claims all describe Crunchbase MCP, which delivers private market data and predictive signals to AI tools and agents.